**I've been doing business development for government clients for years, and a colleague mentioned GovTribe for Claude. What does it actually claim to help with?**

According to its listing in the Claude marketplace, GovTribe "brings U.S. procurement intelligence into your AI workflow", and the listing names four uses. The first is finding relevant opportunities across federal, state and local agencies. The second is analyzing vendor competition. The third is exploring teaming partners, and the fourth is tracking agency spending patterns. These are the listing's own claims about what the integration supports. The same listing says the searches for government contracts, awards and vendors are run directly from Claude.